The `versions` and `archive` paths under an agent's URL handle history and retirement in Claude Managed Agents. Because each update to an agent creates a new version, a `GET` on the first path lists them, and a `POST` to the second archives the agent. With `BASE` set to `https://api.anthropic.com/v1`, the launch-your-agent reference writes them as:

```
GET $BASE/agents/$AGENT_ID/versions
POST $BASE/agents/$AGENT_ID/archive
```